**Why a project document may show no creator in the Claude Compliance API**

A project document returned by the Claude Compliance API can come back with null in place of its creator. That happens if the creator's account has been deleted, and also if the creator is no longer a member of an organization the key may read. Otherwise the creator is given as an object with a tagged user `id` and an `email_address`. This nullable creator information is the `user` field, found on the `DocumentRetrieveResponse` and `DocumentMetadataResponse` objects.